PR Steward, the Claude Code feature that works on GitHub pull requests, may not start by itself on a bot's pull request that has auto-merge on. When a bot is listed in the `steward:` block of `.claude/skills/steward/SKILL.md` on github.com and PR Steward still didn't start on its own, whether auto-merge is on is one of the causes to check on the pull request.